# Claude Science settings in the Compliance API

The Compliance API endpoint `GET /v1/compliance/organizations/{organization_id}/settings` returns an organization's effective settings, meaning the state in force after all policies are applied. A group of Boolean settings in the response describes the standalone Claude Science desktop app.

The master switch is `claude_science_enabled`, which tells you whether the standalone app is on. Its scope is the desktop app only. When the value is false, members might still be able to use Claude Science in Claude.

Five settings cover features of the standalone app:

- `claude_science_custom_connectors_enabled` says whether members can add custom connectors.
- `claude_science_custom_skills_enabled` says whether members can add custom skills.
- `claude_science_modal_enabled` says whether members can connect Modal cloud compute.
- `claude_science_scientific_model_endpoints_enabled` says whether members can use scientific model endpoints.
- `claude_science_memory_enabled` says whether memory is on in the app.

A sixth setting, `claude_science_ssh_hosts_enabled`, reports whether members can use SSH hosts with Claude Science.

The network allowlist setting describes who is responsible for the list. When `claude_science_managed_network_allowlist_enabled` is true, the organization manages the network allowlist for the standalone app. When it is false, each member manages an allowlist of their own.

Work that already exists on a member's computer has its own setting. `claude_science_local_work_import_enabled` reports whether members can import Claude Science work into their account in the organization, and it applies to work that was saved on their computer under another sign-in.

Limits that come from a member's role do not appear in these values. The endpoint also omits settings that the organization's administrators cannot change, such as ones that are not available to the organization.